`diagnose_device` is a router tool that variant v1 of the support-desk "as-tool" example run in anthropics/single-agent-loop-kit added to `app/orchestrator.py`. It takes two required parameters:

- `serial`
- `question`

If a call arrives without a serial number, the code refuses it. In the same file, v1 removed `diagnostics` from the `delegate` enum, so the `diagnostics` subagent is no longer among the values that enum lists.